# Test plan: a Python parser for Claude Academy enrollments

The function under test summarizes one enrollment, the Admin API's record (`type` of `academy_enrollment`) of a member in a Claude Academy course.

```python
def summarize(e):
    actor, status = e["actor"], e["status"]
    is_user = actor["type"] == "user_actor"
    done = status["type"] == "completed"
    return {
        "user_id": actor["user_id"] if is_user else None,
        "email": actor["email_address"] if is_user else None,
        "course": e["course_title"] or e["course_id"],
        "done": done,
        "done_at": status["completed_at"] if done else None,
    }
```

| Case | Input | Expected result |
| --- | --- | --- |
| Ordinary member | `user_actor`, `user_01J3K4L5M6N7P8`, `sam@example.com` | Both values are copied. The ID matches the one that List members returns. |
| No verified email | `email_address` is `null` | `email` is `None`. |
| New actor type | Any type other than `user_actor` | No exception. Anthropic can add types, and `user_id` and `email_address` belong to `user_actor` only. |
| Titled course | `Claude Code 101` | The English title is used. |
| Course not offered to the organization | `course_title` is `null` | `course_id` is used. |
| Nothing started | `enrolled` (no lesson or quiz on Claude Academy yet) | `done` is false. |
| Under way | `in_progress` (a lesson started or a quiz taken) | `done` is false, and `completed_at` isn't read because the field is absent. |
| Withdrew | `withdrawn` | `done` is false. |
| Finished, date unknown | `completed` with `completed_at` of `null` | `done` is true and `done_at` is `None`. |
| New status | An unrecognized `status.type` | `done` is false, because Anthropic can add statuses. |

Two rules shape the fixtures. A member has at most one enrollment in a course, so no fixture repeats a member and course pair. The `completed` status is final, so no sequence of fixtures moves an enrollment out of it.